# Three routes to the same Managed Agents session

Claude Managed Agents is a beta API, and its Create Session endpoint (`POST /v1/sessions`) starts a session from an agent and an environment, where the environment defines the session's container configuration. The endpoint is reachable at `https://api.anthropic.com`, through Claude Platform on AWS, and through Google Cloud (Anthropic managed).

Much of a request carries over unchanged between the routes. In the example calls for all three, the JSON body is identical, and so are these headers:

```
Content-Type: application/json
anthropic-version: 2026-10-21
anthropic-beta: managed-agents-2026-04-01
```

What changes is the URL and the way the caller authenticates.

On Claude Platform on AWS, the region is built into the hostname, and the API path follows directly:

```
https://aws-external-anthropic.$AWS_REGION.api.aws/v1/sessions
```

Google Cloud (Anthropic managed) uses one hostname with a longer path. The API path `/v1/sessions` comes last, after the `/invoke` segment:

```
https://claude.googleapis.com/v1/projects/$ANTHROPIC_GOOGLE_CLOUD_PROJECT/locations/global/workspaces/$ANTHROPIC_GOOGLE_CLOUD_WORKSPACE_ID/invoke/v1/sessions
```

The two cloud examples also name the workspace in different places. The Google Cloud URL holds the project ID, the `global` location and the workspace ID, and that request sends no `anthropic-workspace-id` header. The AWS URL has no workspace segment, so the workspace ID travels in the `anthropic-workspace-id` header instead.

| | Claude Platform on AWS | Google Cloud (Anthropic managed) |
|---|---|---|
| Region or location | Region in the hostname | `global` in the path |
| Workspace ID | `anthropic-workspace-id` header | URL path |
| Project ID | Not part of the example | URL path |